**One proof for several hostnames under the same parent**

To get `auth.example.com` and `app.example.com` covered together, set the Linked billing app's homepage on `example.com`. Proof flows downward from a domain to its subdomains and lasts once granted. Had the homepage been on `app.example.com`, a redirect URI on `auth.example.com` would have been left uncovered. The two hostnames are sibling subdomains, and the domain rules of Linked billing, a Claude Platform OAuth beta feature, don't let one sibling cover another.